An engineer at a recruiting firm drafted three helper agents by copying one prompt and one tool list three times and changing only the names. He asks how the helpers in a team are meant to differ.

In a Claude Managed Agents (beta) specialist team, where a coordinator agent sequences several subagents, the Claude Cookbook multiagent recipe of May 3, 2026 varies three things per role. Each subagent gets its own system prompt, its own output shape, and only the tools it needs for its job.

The recipe's sales team shows this. The researcher uses web search and returns priorities, recent moves, pain points and sources. The case-study picker reads the local library and returns two picks. The pricing modeler works from the rules file and the seat count and returns pricing options. His helpers each need an equally specific prompt, return format and tool list.